Gareth, an operations manager, wanted Claude to split a pile of vendor contract questions into parallel jobs. During setup he switched off a toggle he didn't recognize, and what he got groups his conversations and reference files but never starts any jobs.

He created a classic project, the earlier kind of project in claude.ai chat and Cowork, which has no threads. Threads are the separate worker sessions that a Claude Code project starts for each task. Claude Code Projects are in public beta on Pro, Max, Ultra, Team, and Enterprise plans.

The toggle was **Project coordinator** in the **New project** dialog. If the dialog shows it, it should stay on, because turning it off creates a classic project instead. Gareth opens the dialog again, leaves **Project coordinator** on, and clicks **Create project**.